**If I granted the right scope, can Claude go ahead and delete things or void invoices in SuperBooks?**

Not on the scope alone. The SuperBooks connector for Claude treats deletes and voiding invoices as destructive operations, and it places them behind a second control: a team-level switch called "Destructive AI tools". That switch is OFF by default. It applies in addition to the credential's scope, meaning the permission granted when connecting through OAuth, so both conditions have to be met. A team that has never changed the switch has these destructive operations blocked, whatever scopes were granted.